A hobbyist who uses Claude Code on weekend projects reads about automated security checks and wonders whether they are reserved for some other group of users or still on a waiting list. At the announcement on August 6, 2025, Anthropic stated that both features were available right away for all Claude Code users. That covered the `/security-review` command, which runs a security analysis from the terminal, and the security review GitHub action, which analyzes pull requests automatically. Getting started differs between the two. For the command, the hobbyist updates Claude Code to the latest version and runs it in the project directory. For the GitHub action, Anthropic points to documentation with step-by-step installation and configuration instructions.